**How does k12-lesson-differentiation store the tasks that students work on in a social studies lesson? Does each tier get its own list?**

The source analysis tasks are stored once and shared by all tiers. In the social studies mapping of the `k12-lesson-differentiation` skill (anthropics/k12-teacher-skills repository), `differentiation.json` uses the keys `shared.t1` through `shared.tN`, with one task per key. Each key is faceted, meaning it carries separate values for two audiences:

```
{teacher: "the difficulty and what to watch for, as a plain sentence", student: <the task>}
```

The `teacher` value is a plain sentence giving the difficulty and what to watch for, and the `student` value is the task itself. A lesson with three source analysis tasks would therefore use `shared.t1`, `shared.t2` and `shared.t3`.